Two colleagues compare errors in a team chat. One saw a Claude Code plugin complaint containing `holds records under`; the other saw one about a format version. Neither matches the wording a third teammate pasted earlier, so they assume three separate bugs.

All three are variants of one Claude Code message about `installed_plugins.json`, the file that records installed plugins. With a single unreadable record, it reads `installed_plugins.json holds a record under "<id>" that this version of Claude Code cannot read`. With several such records, the wording changes to `holds records under`. If the entire file declares a format the running version doesn't recognize, the message becomes `installed_plugins.json is in a format (version <N>) that this version of Claude Code does not know`.

The first step in the message's options is to update Claude Code by running `claude update`.